Two kinds of rule cover most site filtering for Claude: reach only these hosts, or never reach these hosts. The first is expressed as `allowed_domains` and the second as `blocked_domains`. Either rule attaches to a tool that goes out to the web, meaning `web_search` for searching or `web_fetch` for fetching pages. Together, these two tools and two fields make up web domain restrictions on Claude Platform, offered in the Messages API and, in Beta, in Managed Agents.